Two calls, one `if` statement and a second model name make up the workaround in a podcast show-notes generator. When Claude Fable 5.2 declines an episode transcript, the Ruby code sends it again to Claude Opus 4.8.

Server-side refusal fallbacks, a beta feature of the Claude API, move that second attempt to the server. They are opt-in, and in the Anthropic Ruby SDK two settings on the beta messages call enable them: the beta header `server-side-fallback-2026-07-01` and `fallbacks: [{model: "claude-opus-4-8"}]`. The `betas:` keyword is valid only on `client.beta` methods, so the request uses `client.beta.messages.create`.

```ruby
response = client.beta.messages.create(
  model: :"claude-fable-5-2",
  max_tokens: 16000,
  messages: [{ role: "user", content: transcript }],
  fallbacks: [{ model: "claude-opus-4-8" }],
  betas: ["server-side-fallback-2026-07-01"]
)
```

This applies where the provider supports server-side fallbacks. On other providers, the SDK's client middleware does the retry.